**The dialog's file or values after a verify role failure**

The **Connect storage** dialog's file or values are the first thing to confirm when Enterprise Frontier Safeguards (EFS, beta) **Test setup** reports "Anthropic could not assume the verify role" and the roles lack fixed names or the bucket passed before. Check that AWS setup completed with them and that the entered AWS account ID and region match the deployment. Changing either means deleting the storage destination and connecting a new one. A file copied from elsewhere can create role names the test can't find; reconnect with a new bucket name and the dialog's file.